Mei, an IT administrator at a publishing house, wrote a helper that attaches workspaces to a federation rule in her Anthropic organization. She then copied it to make a detach helper and kept the rule's ID as the first argument, which is the wrong value for that call.

In the Anthropic TypeScript SDK, these links are handled by `client.organization.federation.rules.workspaces`. `list` and `add` both start with the rule ID and use /v1/organizations/federation_rules/{federation_rule_id}/workspaces: `list` sends GET and returns `FederationRuleWorkspacesPageCursor`, while `add` sends POST and returns `FederationRuleWorkspace`. `remove` is the exception, because its first argument is the workspace ID. It sends DELETE /v1/organizations/federation_rules/{federation_rule_id}/workspaces/{workspace_id} and returns `WorkspaceRemoveResponse`.

```ts
const links = client.organization.federation.rules.workspaces;

await links.list(federationRuleID, { ...listParams });
await links.add(federationRuleID, { ...addParams });
await links.remove(workspaceID, { ...removeParams }); // workspace ID first
```